**I've been trying out the Investment Banking plugin from anthropics/financial-services. My understanding is that if I run `/process-letter` without saying which kind of letter I want, Claude is supposed to check with me first. Have I got that right?**

That's correct. When no letter type is specified, the command tells Claude to ask what stage the process is in. If you do specify a type, Claude is instructed to use it. The command names three types: IOI (indication of interest), final bid and management meeting invite.

Its argument hint, the text suggesting what to type after the command, mentions only two of those:

```
argument-hint: "[IOI or final bid]"
```

A management meeting invite is still a valid choice, because the command's instructions list it even though the hint leaves it out.